**Pausing a beta deployment and reversing the pause in Go**

A deployment is paused with a POST to /v1/deployments/{deployment_id}/pause, and the pause is lifted with a POST to /v1/deployments/{deployment_id}/unpause. Both requests give the deployment object back, typed in Go as `*anthropic.BetaManagedAgentsDeployment`. Each has a dedicated params struct that follows the deployment's ID. The Anthropic Go SDK calls these beta operations `client.Beta.Deployments.Pause` and `client.Beta.Deployments.Unpause`.

```go
client.Beta.Deployments.Pause(ctx context.Context, deploymentID string, body anthropic.BetaDeploymentPauseParams) (*anthropic.BetaManagedAgentsDeployment, error)
client.Beta.Deployments.Unpause(ctx context.Context, deploymentID string, body anthropic.BetaDeploymentUnpauseParams) (*anthropic.BetaManagedAgentsDeployment, error)
```